**My telemetry label is under 255 characters, so why is it too long?**

*I counted carefully. The value I'm adding as a resource attribute in Claude for Government is about 240 characters, with some spaces and accents, and the Config page won't accept it.*

The limit is measured in bytes, not characters. Claude for Government release 2026.09.02.1 made a breaking change to the "Telemetry resource attributes" setting under Config > Compliance and telemetry: it started refusing a value longer than 255 bytes. A space or an accented letter counts as three or more bytes, so a 240-character value with several of them can exceed the limit. Shorten it or drop those characters. Values saved earlier are checked only when the setting is next changed.